Duplicate entries creep into a Claude Enterprise chat export that treats each Compliance API list result as new. In a List chats walk ordered by `updated_at`, an already exported chat returns after it gains a message, enters or leaves a project, or is deleted in claude.ai; renames and similar edits may or may not bring it back. Keying the processing on the chat's `id` makes repeats safe. One kind of repeat needs different handling, a chat with nothing left to fetch because its user deleted it, and the signal for that case is a populated `deleted_at`.